Midway through a long database migration, an operations assistant must hand the engineer a specific SQL statement to review, character for character. The developer considered scraping it from the status line that the app already shows.

That status line comes from progress updates, the short notes Claude writes between tool calls. They appear on the Messages API when `thinking.display` is `"updates"` and the `thinking-display-updates-2026-08-18` beta is sent. The text of a progress update is a summary, and Claude can skip one, so it is a poor carrier for a statement that must arrive verbatim.

When people need exact text partway through a task, such as code, give Claude a custom tool that sends a message. A custom tool is one the developer defines and the app runs. Claude calls it with the SQL, and the app displays that input to the engineer.